**Does the bio-research plugin's scvi-tools skill give any troubleshooting help for when scANVI label transfer goes badly? I'm new to this and would like to know what it covers.**

It does. The label transfer reference, `label_transfer.md`, in the scvi-tools skill of Anthropic's bio-research plugin includes a troubleshooting table for scANVI label transfer, the technique of predicting cell types in unannotated query data with a model trained on an annotated reference. Four problems appear in it: getting many low-confidence predictions, getting wrong predictions, a gene mismatch between reference and query, and every cell receiving the same prediction. Each row pairs the problem with a cause and a solution. The gene mismatch row, for example, blames different gene naming and recommends converting gene IDs.